`take_finished(0)` opens `end_running_calls()`, the cleanup function of Anthropic's Python async tool loop for the Claude Messages API. It gathers the final results that the loop never sent. The function then appends one `failed` result for each `tool_use_id` left in `running`, the record of unfinished background calls:

```python
unsent = take_finished(0)
stopped_text = (
    "This tool call was stopped before it finished. Its outcome is unknown."
)
for tool_use_id in running:
    unsent.append(
        {
            "type": "tool_result",
            "tool_use_id": tool_use_id,
            "content": f"{packages[tool_use_id]}: {stopped_text}",
            "status": "failed",
        }
    )
```

`packages` supplies the package name that begins each message.